Claude Approvals, the Claude Ship check that applies an approval policy you write to GitHub pull requests, carries a warning about automated merging. If you use GitHub auto-merge or a merge queue together with a policy that doesn't require a person's approval, a change can merge without anyone acting. Claude Approvals is in public beta on Team and Enterprise plans, and its policy file is where you set how many people must approve changes to a path.